**Q: I'm new to the Claude API and keep seeing Claude Fable 5 and Claude Mythos 5 mentioned together. What's the difference, and can I use either?**

They launched together on June 9, 2026, with different audiences. Claude Fable 5, model ID `claude-fable-5`, launched as Anthropic's most capable model open to all customers. Claude Mythos 5, model ID `claude-mythos-5`, is for Project Glasswing participants. Unless you take part in Project Glasswing, Claude Fable 5 is the one of the pair to use.

Three capabilities are common to both models. Each supports a 1M token context window by default, allows up to 128k output tokens, and has adaptive thinking always on.